**Signing secret lifecycle in Inference hooks**

The webhook signing secret of Claude Enterprise Inference hooks is created the first time an endpoint is saved, and claude.ai reveals it on that single occasion. Retrieval afterward is impossible; rotation is the only later option. Copy the value and store it securely before clicking **Next**. Your AI security server, which returns allow or deny verdicts, relies on the secret to verify the signature of each incoming request, and the connection test is one of those signed requests.